**How to start efficiency-first with Claude Haiku 5.5**

Efficiency-first is one of two general ways to begin testing Claude models. It means building on a faster, more cost-effective model and moving up only when the evidence demands it.

1. Build the first implementation on Claude Haiku 5.5.
2. Test the use case thoroughly.
3. Check the results against your requirements.
4. Upgrade only if it is necessary to close a specific capability gap.

Working in this order keeps iteration quick and development spending low, and for many common applications the first model turns out to be enough.

**When to use it.** Choose this path for early prototyping and development, for applications with tight latency requirements, for cost-sensitive builds, and for straightforward tasks that run at high volume. Claude Haiku 5.5 is the suggested starting model whenever the lowest latency and price are the main need. Typical uses are real-time applications, high-volume intelligent processing, subagent tasks, and cost-sensitive deployments that still call for strong reasoning.

**How to judge step 4.** An upgrade decision should rest on measurements. Write benchmark tests for your own use case, since a good evaluation set matters more than any other step in the process. Run those tests with the prompts and data that your application really uses. Compare Claude Haiku 5.5 with the candidate model on accuracy, on response quality, and on how each treats edge cases. Finally, weigh any performance gain against what it adds to the bill.